`/disable`, a command in the legal-builder-hub plugin of Anthropic's claude-for-legal GitHub repository, performs a second rename when the community skill being disabled ships hooks, meaning automatic triggers. Besides renaming `SKILL.md`, it gives the file `hooks/hooks.json` the name `hooks.json.disabled`:

```
hooks/hooks.json  ->  hooks.json.disabled
```

The effect is that no automatic triggers fire for as long as the skill is disabled. This step is conditional on the skill actually shipping hooks in `hooks/hooks.json`.